Nadia runs a small online shop that sells handmade candles, and her brother sells scheduling software to dental offices. Neither of them has a marketing team, and both would like marketing advice they can reach from inside Claude. They want to know whether such a thing exists and who makes it.

One option is Marketing Brain - SaaS, eCommerce & Sales, a plugin listed in the Claude marketplace on claude.com. Its publisher is Poptin. The plugin offers marketing expertise for the three areas in its name: SaaS (software as a service), eCommerce and sales. Nadia's shop falls under eCommerce and her brother's product under SaaS, so the same plugin addresses both businesses. Poptin sums it up as "Marketing expertise at your fingertips." The listing is at https://claude.com/marketplace/plugins/marketing-brain-saas-ecommerce-sales.